**The seven tools of `memory_toolset_20261030`**

`memory_toolset_20261030`, the memory toolset of Claude Managed Agents on Amazon Bedrock (beta), contains seven tools that work on the memory stores attached to a session. Three of them read:

- `memory_list`
- `memory_read`
- `memory_search`

The other four write:

- `memory_write`
- `memory_str_replace`
- `memory_append`
- `memory_delete`

A writing tool is offered only when a store is attached `read_write`.